Sandboxes, their policies, and their logs are handled by a local service called the gateway, which the NVIDIA OpenShell installer starts after adding a system package (Homebrew on macOS, `sudo` on Linux). A working setup shows "Status: Connected" when `openshell status` is run. Because the CLI differs in 0.0.x releases, the version matters, and the one tested with the Claude Managed Agents demo in anthropics/claude-quickstarts is 0.1.2:

```sh
curl -LsSf https://raw.githubusercontent.com/NVIDIA/OpenShell/v0.1.2/install.sh | OPENSHELL_VERSION=v0.1.2 sh
```